**Q: How do I enable Remote Control for just one Claude Desktop session, and how can I tell whether it worked?**

Remote Control connects a local or SSH session in the Code tab so that it appears on your other signed-in devices. To turn it on for a single session, use that session's **Remote Control** switch, or type this in its prompt box:

```
/remote-control
```

To see whether the session is connected, check the **Remote Control** switch in the **Environment** card of its session details panel. In a session that connected automatically when it started, the command leaves Remote Control on and shows a message saying so, with a **Turn off** option.